**How to Prepare a Linux Project for Raw Data in the Zoom Video SDK**

These steps follow the Video SDK for Linux architecture guide in the partner-built Zoom plugin, which is part of the anthropics/knowledge-work-plugins repository. They cover what has to be in place for a program that handles raw data, meaning the audio, video and share data that the SDK delivers to your callbacks.

1. **Supply the Qt5 libraries.** The SDK requires Qt5, and the libraries come bundled in the SDK package. Copy them from `samples/qt_libs/Qt/lib/`, then create symlinks for the versioned libraries.

2. **Install and configure PulseAudio.** On Linux, the raw audio features require it. The commands below install the package and write `~/.config/zoomus.conf` with a `[General]` section that contains `system.audio.type=default`.

```bash
sudo apt install -y pulseaudio
mkdir -p ~/.config
echo "[General]" > ~/.config/zoomus.conf
echo "system.audio.type=default" >> ~/.config/zoomus.conf
```

3. **Include the SDK headers.** The guide's complete bot example opens with three includes and a namespace macro.

```cpp
#include "zoom_video_sdk_api.h"
#include "zoom_video_sdk_interface.h"
#include "zoom_video_sdk_delegate_interface.h"

USING_ZOOM_VIDEO_SDK_NAMESPACE
```

4. **Select heap mode for all three kinds of raw data.** The guide's instruction is "Always use heap mode for raw data". The setting lives in three fields of `ZoomVideoSDKInitParams`, the structure passed to `initialize`: one for video, one for share and one for audio. Each receives the same value.

```cpp
ZoomVideoSDKInitParams init_params;
init_params.videoRawDataMemoryMode = ZoomVideoSDKRawDataMemoryModeHeap;
init_params.shareRawDataMemoryMode = ZoomVideoSDKRawDataMemoryModeHeap;
init_params.audioRawDataMemoryMode = ZoomVideoSDKRawDataMemoryModeHeap;
```